Nadia's MCP server lets users read files, fetch web addresses and run a system utility, and she worries about what a malformed or hostile argument could do. The best practices reference in the mcp-builder skill of Anthropic's anthropics/skills repository lists five input validation practices. File paths should be sanitized to prevent directory traversal, where a path reaches outside the intended folder. URLs and external identifiers should be validated. Parameter sizes and ranges should be checked. System calls need protection against command injection. Finally, all inputs should go through schema validation, with Pydantic and Zod named as the tools for it. Nadia works through her three tools against this list and defines a schema for every input.